Claude Opus 4.7 respects effort levels more strictly than Claude Opus 4.6 does, and the difference is strongest at `low` and `medium`. Effort is the Claude API parameter that sets how many tokens go into a response (`output_config.effort` in the Messages API). At the lower levels, Claude Opus 4.7 scopes its work to what was asked and does not go on to do more than the request called for.